**Reopening a huge, old session**

A researcher returns to a weeks-old Claude Code conversation about her simulation code. It has grown past 40MB, and reopening it was once so slow that she pasted her own notes into a fresh session instead.

The `/resume` command, which reopens an earlier session from inside Claude Code, improved in two steps. Claude Code 2.1.116 (April 20, 2026) made it significantly faster on large sessions, up to 67% on sessions of 40MB or more, and handled sessions with many dead-fork entries more efficiently. Claude Code 2.1.117 (April 22, 2026) made `/resume` offer to summarize stale, large sessions before re-reading them, matching what the `--resume` command-line flag already did.

She types `/resume`, chooses the old conversation, and can accept the summary offer in place of writing her own recap. The 67% figure is an upper bound.